Ingrid looks after developer workstations. She added a hook that records each successful login to Claude Code, yet one engineer swears he finished signing in to claude.ai from his terminal and no entry appeared.

Her hook matches `auth_success`, the `Notification` type that fires when authentication completes. A second type explains the gap. When a claude.ai sign-in from a terminal session completes but Claude Code can't save the new credentials to its credential storage, `auth_storage_failure` fires, and it does so in place of `auth_success`. That type requires Claude Code v2.1.288 or later. A separate matcher for each type lets her see both outcomes:

```json
{
  "hooks": {
    "Notification": [
      {
        "matcher": "auth_success",
        "hooks": [
          { "type": "command", "command": "/path/to/log-signin.sh" }
        ]
      },
      {
        "matcher": "auth_storage_failure",
        "hooks": [
          { "type": "command", "command": "/path/to/flag-storage.sh" }
        ]
      }
    ]
  }
}
```